A woman who runs a small pottery studio wants to start posting short vertical videos on Instagram. She can film her work, but she has never planned an opening line, written a script or chosen a thumbnail, and she would like help from Claude across the whole process.

Instagram Reels Skills - Automations.app is a plugin listed in the Claude marketplace for this kind of work. It bundles 12 skills for Reels, and all of them are instruction-only. Together they cover concepts, hooks, scripts, storyboards, pacing, captions, covers, accessible editing, production briefs, series, Insights analysis and creative tests.

That range fits her needs because it includes planning the idea, preparing the video for editing and analyzing Insights. The listing, at https://claude.com/marketplace/plugins/instagram-reels-skills-automations-app, has an "Add to Claude" link that opens in a new tab.